"Who is NOT in this dataset?" is a question to ask before reaching any conclusion. An analysis of "current users" leaves out everyone who churned, and a study of "successful" outcomes may have no "unsuccessful" ones beside it. Whenever only the entities that still exist are examined, and deleted, churned or failed ones are ignored, the result suffers from survivorship bias, one of the pitfalls cataloged by the `/validate-data` skill in Anthropic's knowledge-work-plugins data plugin.